Craft breweries use a label-copy generator and were signed up over many months. Now the team plans to require each brewery's own credential for billing, and a developer is drafting the preflight checklist.

The change is disabling operator-only authentication in Linked billing, a Claude Platform OAuth beta feature. That default lets the operator service account bill linked customers without their OAuth access tokens. The Claude Console's own check is narrow: it looks only for `billing:attribution`, `offline_access`, and a default workspace on the app. The checklist therefore needs two items that you verify yourself:

- The store holds a refresh token for every linked brewery.
- Requests made with their access tokens work.

A brewery that approved without `offline_access` gets a refresh token by approving again. After the change, losing a brewery's refresh token means you can't bill that brewery until it links again.